Priya leads a security team that keeps threat models and other background documents alongside its code scans in Claude Security. She tracks who added, edited, removed or rolled back each one in a shared spreadsheet that nobody remembers to fill in.

The Claude Compliance API activity feed already records this. A scan project's knowledge documents, such as its threat model, have four activity types in `GET /v1/compliance/activities`:

- `claude_security_knowledge_document_created`
- `claude_security_knowledge_document_updated`
- `claude_security_knowledge_document_deleted`
- `claude_security_knowledge_document_version_restored`

Priya passes these four values in the `activity_types[]` query parameter, which cannot be combined with `exclude_activity_types[]`. A page can hold fewer than `limit` activities while `has_more` is `true`, so her script keeps paging until `has_more` is `false`.